`source.file` and `source.url` are two forms of image source for an initial user message in the `anthropic_beta_deployment` resource of the Anthropic Terraform provider. The first carries `file_id`, the ID of a previously uploaded file. The second carries `url`, the URL of the image to fetch. Each is nested under `initial_events.user_message.content.image`.

```terraform
content = [
  { image = { source = { file = { file_id = "<file_id>" } } } },
  { image = { source = { url = { url = "https://example.com/photo.jpg" } } } },
]
```